# Loud changes and quiet changes in self-hosted Claude Managed Agents 0.20.0

A test suite catches changes that produce errors and tends to miss those that don't. Sorting the 0.20.0 changes this way shows where manual review is needed.

## Changes that announce themselves

- **Batch size.** The release capped a request at 50 events. A larger batch gets a `400` error and must be split.
- **Duplicate skill names.** Session creation began failing when an agent and its subagents hold two different skills with one `name`. Rename one or remove it.
- **A newly required beta.** Four reads under `/cma-server/` started returning `400` unless `anthropic-beta` includes `self-hosted-2026-12-01`: `sessions/{id}/sandbox`, `sessions/{id}/egress`, `environments/{id}/sandbox_options`, and `admin/model_requests/{message_id}`. Add the value per request and keep it out of client defaults. From 0.17.0 or earlier, add it only after upgrading.

## An error with a hidden consequence

A session update that drops an MCP server but leaves its toolset returns `400`, and the agent still has its access. A client that ignores the error has revoked nothing. Remove both in one update.

## Changes with no error to catch

- **A missing event.** Approving, denying, or sending a result for a tool call that is already closed might not yield `session.status_idle`. A client that waits for that event after a repeated answer can stall.
- **Repository skills.** The release began telling agents to follow skills in a Git repository's `.claude/skills`. Review who can commit to repositories that sessions use.
- **Session metadata.** A caller with the `developer` role became able to set session metadata to pose as someone else. If any service trusts that metadata in headers or agent tokens, keep the role for trusted people only.